A chat product whose history is filling its input budget may want early exchanges condensed and the latest ones preserved exactly. Before building that on Claude, two checks apply. First, the chosen model has to be among the select models that support it, because coverage is not universal. Second, requests have to opt in to a beta, since the capability is not yet part of the standard Messages API. The capability is called keep-tail compaction, and the opt-in is the required beta header `compact-2026-09-04`.